**Q: Do I need to learn special keywords or some command syntax before Claude will understand me?**

You don't. The messages you send Claude are called prompts, and the best approach is to write them naturally and conversationally, as you would speak to a coworker or friend. A prompt can be as simple as "How do I hang a picture frame in my room?" It can also be a complex request: a multi-step project, an analysis, creative writing, coding, or another technical task. Ordinary sentences are the way to ask at both ends of that range. It does help to include detail, since Claude can assist you better the more specific your request is.